So that a postmortem can be built from an investigation, an agent in Anthropic's "Ship Your First Managed Agent" workshop records its findings as structured JSON in addition to replying in prose. The file goes to `/workspace/findings/<INCIDENT_ID>.json`, where `<INCIDENT_ID>` stands for the id of the incident under investigation. The instruction applies when the agent was given an incident id. It is part of the write-up rules in the `incident-triage-runbook` skill of the anthropics/cwc-workshops GitHub repository.